**Comparison: what an approval request must disclose in Common Room's contact-actions skill**

The contact-actions skill in the Common Room plugin forbids Claude from running any action without the seller's approval. A single approval covers the audience (or, for a filter-based audience, the count and the filter), the action, the destination, the sender and any edited messages. It must also say what can't be undone, and that statement depends on where the contacts are going.

| Destination | What can't be undone |
|---|---|
| Sequence, cadence or flow | It sends real outreach now and on its schedule |
| HubSpot workflow | It runs its own automation and can send emails on its own |
| Salesloft AI email task | It queues an email for the rep to review and send |
| CRM export | It overwrites fields on existing records |

Two more disclosures concern RoomieAI, which writes messages for destinations that use its prompts. Edited RoomieAI messages stay on the contact and are used in later enrollments, and any message without a saved edit is written by RoomieAI at send time. The second point weighs most on filter runs, since the skill says these can't carry edits at all, and Claude has to tell the seller this.

The Salesloft AI email task differs from a sequence in who sends and where editing happens. A sequence sends by itself, whereas the task waits for the rep. The skill accordingly treats any drafts for the task as a preview: Claude omits messages from the run and directs the seller to make changes to the email in Salesloft before sending it.